**Q: When `mcp-publisher login dns` fails, my habit is to generate a new keypair and try again. Is that the right first move?**

No, start with what you published. When `mcp-publisher login dns` or `mcp-publisher login http` fails against the official MCP Registry (in preview), check the published proof record before you change keys or retry. The proof record is the `v=MCPv1; k=...; p=...` string, published in a DNS TXT record or in the `/.well-known/mcp-registry-auth` file. Also read the detailed error that the Registry returns. A fetch failure and a signature mismatch have different causes, and the error text shows which of the two you are dealing with.